Missing reasoning between one tool call and the next is expected when a Claude Messages API request sets `budget_tokens` without the required beta, because thinking between tool calls depends on that beta in this mode. The same mode has a second tool restriction: trying to force a tool call produces an error. Developers meet both limits under extended thinking, the deprecated fixed-budget setting for earlier Claude models.